**Search result citations compared with custom content documents**

*I already use custom content documents with the Citations feature on the Claude API. Now I'm adding `search_result` blocks for our retrieval pipeline. Is there a new way of thinking about citation boundaries that I have to learn?*

There isn't. `search_result` blocks follow the same block-based model as custom content documents in the Citations feature: a citation covers a range of the text blocks you supplied.

With a search result, those blocks live in its `content` array. The citation has the type `search_result_location`, its `start_block_index` and `end_block_index` give the range, and `cited_text` holds exactly the text of that range. Smaller, focused blocks produce finer boundaries, while a single combined block makes each citation return the full text.